A fitness studio chain has cancelled its old class-booking vendor, and a developer wants Claude's stored login for that service gone today. Her `DELETE` request is refused with `403`:

```text
Bundle Credentials are not enabled for this organization; an organization owner can delete the credential in claude.ai
```

The login is a credential in a Claude Tag Bundle, which can also hold repositories, plugins and domain entries. She is calling the Claude Tag API, which is in beta and open to Claude Enterprise organizations only. The code in `error.details.error_code` is `claude_tag_credentials_not_enabled`, and it appears when someone tries to delete a credential while the organization can't use the credential endpoints.

The deletion is still possible by another route. She sends an organization owner the Bundle and the credential in question, and the owner deletes it in claude.ai.